An all-in-one platform for building successful products can be the place where a developer views Claude requests, tool uses and Managed Agents sessions. Among Anthropic's partners for OpenTelemetry traces from the Claude API and the Anthropic SDK, the platform with that description is PostHog. The rule that applies to it applies to every destination: the platform must accept OTLP, which stands for OpenTelemetry Protocol.